The main Zoom MCP (Model Context Protocol) server currently has four tools, as listed in the `zoom-mcp` skill of the Zoom plugin for Claude:

- `get_meeting_assets`
- `search_meetings`
- `get_recording_resource`
- `recordings_list`

Some MCP clients add a namespace to server tools in their UI, so the last one may appear as `zoom-mcp:recordings_list`. The skill says to treat the raw names in the list above as authoritative.